The name `BetaSystemMessageParam` marks the beta-path version of a mid-conversation system message in Anthropic's C# SDK for the Claude API. A mid-conversation system message is a system instruction placed among a conversation's messages, separate from the top-level system prompt. Code on the beta path builds that entry as a `BetaSystemMessageParam`, while code outside the beta path builds it as a `SystemMessageParam`.